**More actions**, the three-dot menu at the end of each row on the Claude Console's App integrations page, holds the **Revoke** command for apps that reach Claude through App Attest. Use it on a compromised or retired app and confirm. Outstanding tokens are revoked, devices can't request new ones, and the action is permanent. The page lists integrations from all workspaces in the organization and offers a **Workspace** filter. To restore access for an app built on the beta Claude for Foundation Models Swift package, create a new integration and update the app with its client ID.